**What kinds of mistakes should I plan for before letting Claude operate a desktop through the computer use tool?**

Plan for errors in where Claude acts and errors in what it chooses to do. On the first, Claude might make mistakes or hallucinate when it outputs specific coordinates. On the second, it might select the wrong tool, or take an unexpected action while trying to solve a problem.

Conditions matter too. Reliability might drop in niche applications and in tasks that touch multiple applications at once. Write prompts carefully for complex tasks. If Claude clicks the wrong element, positional wording such as "the blue Submit button in the bottom-right" and smaller steps can help. Always review and verify the actions and logs.